Priya is writing a small internal tool that stores an access token for her team's MCP server, and she needs to know what comes back so she can define a matching record type. The call she wants is Create a Credential in the Claude API's Managed Agents beta: `POST /v1/vaults/{vault_id}/credentials`, where a vault is the container that holds credentials. A successful call returns HTTP 200 with a JSON credential object. For a static bearer credential, meaning a fixed token for an MCP server, the example response has nine fields:

```json
{
  "id": "vcrd_011CZkZEMt8gZan2iYPQfSkw",
  "archived_at": null,
  "auth": {
    "mcp_server_url": "https://example-server.modelcontextprotocol.io/sse",
    "type": "static_bearer"
  },
  "created_at": "2026-03-15T10:00:00Z",
  "metadata": {
    "environment": "production"
  },
  "type": "vault_credential",
  "updated_at": "2026-03-15T10:00:00Z",
  "vault_id": "vlt_011CZkZDLs7fYzm1hXNPeRjv",
  "display_name": "Example credential"
}
```

Her record therefore needs `id`, `archived_at`, `auth`, `created_at`, `metadata`, `type`, `updated_at`, `vault_id` and `display_name`. She should let `archived_at` be null, and treat `display_name` as optional or null.